Lena administers developer machines and has added a deny rule covering a command the team shouldn't run. A developer's Claude Code skill runs that same command to gather context, and he expects a pop-up asking whether to allow it just this once. No pop-up appears; the skill simply stops.

That is how Claude Code treats injected commands, the `` !`<command>` `` placeholders that run while a skill renders and get replaced by their output. They never prompt for permission during rendering. Claude Code checks each one against the permission rules first, and a command that a deny rule matches aborts the invocation with `Shell command permission check failed for pattern "..."`.

Lena's rule therefore holds inside skills too. Listing the command in the skill's `allowed-tools` frontmatter won't override a deny match, so the developer removes the command from the skill or asks her to revisit the rule.